**Claude Tag stops because usage credits aren't available**

Luis, a curriculum designer, asks Claude in Slack to revise a lesson sequence, and the thread returns:

> This request needs usage credits that aren't available and I couldn't finish this turn. Enable or purchase usage credits in claude.ai, then mention me to retry.

He isn't sure whether he broke something or whom to ask. In Claude Tag, the Slack app he mentions as `@Claude`, this message means the organization's usage credit balance can't cover the request, so the turn stopped. The session is still there.

The fix belongs to an admin, who enables or purchases usage credits in claude.ai for the organization. That admin is whoever manages the organization's Claude account at claude.ai, often not the Slack administrator. Once credits are in place, Luis mentions `@Claude` in the same thread to retry.